**I unzipped the Zoom Video SDK for macOS and expected the full release notes to be inside. They do ship in the package, don't they?**

They don't, according to the macOS Video SDK versioning reference in the partner-built Zoom plugin for Claude (anthropics/knowledge-work-plugins repository). That reference, which examined `zoom-video-sdk-macos-2.5.0.zip`, says the changelog details are hosted externally and that the package "only provides pointer links". To read what changed, you follow those links out of the package. The reference lists this point under "Contradictions or drift to watch", its heading for things a developer should keep an eye on, and it also notes under its package evidence that the changelog link is external to the package contents.